**`!fork` carries the original thread as background**

A thread created with `!fork`, the Claude Tag command that continues a Slack conversation in a new thread, does not begin from nothing. The new conversation starts with the original thread as background. Because of that, nobody has to re-explain the context before Claude can act on the prompt. This holds whether the fork stays in the same channel or goes to another public channel. Only threads in public channels that Claude is part of can be forked.